**The structure of the commerce-agents examples**

Anthropic's GitHub repository anthropics/commerce-agents defines two agents built on Claude: a shopping agent that a business embeds in its app for customers, and a merchant agent that its staff use to run the back office. The `examples/` directory demonstrates them in four verticals, and in each one both agents work over a single catalog. The verticals are `retail/` (ACME), `travel/` (ACME Travel), `telecom/` (ACME Mobile) and `entertainment/` (ACME Tickets). ACME is a fictional company.

Every vertical has the same four folders. Its `api/` folder is one FastAPI process that contains the two mock backends, the two agent configs in `agent_config.py`, the vertical's own routes and presentation extensions, and the merchant router, mounted under `/api/merchant`. Its `data/` folder holds the fixtures that both backends load. The remaining two, `storefront-web/` and `merchant-web/`, are Next.js apps.

Code that the verticals have in common sits in two shared folders. On the server side, `demo_common/` supplies the host code for all four APIs:

- `host.py`: the app and middleware
- `sessions.py`: the session store
- `storefront.py`: the storefront routes
- `merchant.py`: the merchant router
- `memory.py`: the memory routes and the fixture seeder
- `*_fixtures.py`: mock-backend helpers

For the web apps, `web-shared/` is the npm package that all eight of them import. It provides the API client, the session and turn hooks, the event types, the transcript and inspector components, shared primitives and icons, and two app frames, `storefront/` and `portal/`. Its `protocol.ts` mirrors `commerce_common/streaming.py`. The workspace in `examples/package.json` takes in `web-shared` together with every `*/storefront-web` and `*/merchant-web`, so a single `npm ci` installs them all.